**Telling subagents apart by color in Claude Code**

So that subagents and parallel tasks can be told apart in the transcript, Claude Code draws each one in one of eight named colors: red, blue, green, yellow, purple, orange, pink or cyan. The actual shade comes from a theme token built from the color name plus `_FOR_SUBAGENTS_ONLY`. For instance, `color: blue` in a subagent's definition resolves to `blue_FOR_SUBAGENTS_ONLY`. A custom theme file in `~/.claude/themes/` can redefine the shades under `overrides`:

```json
{
  "name": "Agent shades",
  "overrides": {
    "blue_FOR_SUBAGENTS_ONLY": "#2563eb",
    "cyan_FOR_SUBAGENTS_ONLY": "#67e8f9"
  }
}
```